Moving a furniture retailer's old product catalog into a new database takes a Claude-based agent several days, one conversation per batch. Each morning an engineer pastes in what the agent worked out earlier: which supplier codes are duplicates, which columns hold inches, and which batches are finished. When she forgets, the agent rediscovers it all.

The memory tool addresses this gap. Launched in beta on September 29, 2025, it enabled Claude to store information and consult it across conversations. Given the memory tool, the migration agent can save a finding such as the duplicate supplier codes during one batch and look it up when a later batch begins in a fresh conversation. The engineer no longer has to carry those notes by hand. As of February 17, 2026, the memory tool no longer required a beta header.